Kofi and his lab partner have been discussing an equipment order in a Slack direct message (DM). Kofi mentions `@Claude` to compare two quotes, and Slack answers with "Agents can only be added at the start of direct messages." Slack adds an agent such as Claude to a DM only when the DM is created, so the mention never arrived.

He can continue with Claude Tag, the Claude agent in Slack, in either of two places. To keep his partner involved, he takes the offer in Slack's notice to move the conversation to a private channel with the same people that includes Claude, then mentions `@Claude` in the new channel. If Claude is silent there or replies with a setup notice, the usual checks for an unanswered mention apply, such as whether Claude Tag is turned on for the channel. To work alone, he messages Claude directly in a one-to-one DM.